# How to test an iOS app from a project in Claude Code Desktop

Claude works in the cloud by default when you use Projects, and Apple's iOS Simulator runs on your Mac. Remote Control closes that gap: it lets Claude work on your Mac instead, where it can test the app in the iOS Simulator pane, the live view of a simulated iPhone or iPad next to your conversation.

**Before you start.** The pane is in public beta on macOS for Pro, Max, Ultra, Team, and Enterprise plans, except Enterprise organizations with a HIPAA configuration enabled, and it isn't available with a third-party provider. It needs macOS 15 or later and Xcode with the iOS platform installed. Testing from Projects also needs Claude Desktop v19.28495.0 or later. On Team and Enterprise plans, Remote Control must be on for your organization.

1. In Claude Desktop, open **Settings > Code** and set the Remote Control dropdown to **Continue and start new sessions** or **Only start new sessions**. Either value works.
2. On the same settings page, add your app's folder to the **Folders** list so that Claude can edit files and run commands in it.
3. In the **Code** tab's sidebar, select **Projects**, then open or create a project.
4. In the project's conversation, describe the test and tell Claude to use Remote Control:

```text
Using Remote Control on my Mac, build the app and run it in the simulator to check the onboarding flow.
```

5. Allow access if Claude asks to work in your app's folder.
6. Click the thread when it appears in the conversation. A thread is the separate session in which Claude tests the app. If no simulator pane is visible, open the **⋯** menu in the thread's header and select **iOS Simulator**.